**Why a call with an object argument was blocked regardless of its contents**

An MCP tool call in Claude Code can be denied, or prompted for, even though nothing in the argument resembles the value in your rule. That happens when Claude passed an object for the parameter, or a list with an object inside it: the written value is then not compared. A list holding only strings, numbers, or Booleans is different, because there one matching element triggers the rule. Both behaviors belong to deny and ask parameter rules for MCP tools, such as `mcp__github__create_pull_request(repo:acme-private*)`, which need v2.1.352 or later in settings files.